Two shell routines sit in Hana's repository for her data-cleaning agent: one prepares the environment, and the other does upkeep. She picks between them with a hand-set flag and keeps forgetting to flip it.

Her agent uses the Claude Agent SDK for TypeScript, which passes event details to callbacks called hooks. The `Setup` hook's input, `SetupHookInput`, has `hook_event_name: "Setup"` and a `trigger` field limited to two strings, `"init"` and `"maintenance"`. She can branch on `trigger` and drop the flag:

```typescript
function chooseRoutine(input: SetupHookInput) {
  if (input.trigger === "init") return "prepare";
  return "upkeep"; // input.trigger === "maintenance"
}
```

The `trigger` field is required, so the function needs no check for a missing value. Apart from the event name and the common fields inherited from `BaseHookInput`, it is the only field the type defines.